`~/Applications` is the user's own Applications folder, one of two places where Claude Desktop for macOS can be installed. When the app lives there, users can update it without administrator privileges. This differs from `/Applications`, the system folder, where updating Claude Desktop calls for administrator access along with write permissions on the folder, the app and its files.